**`Plugin contains a top-level bin/ directory`**

An error beginning with these words comes from organization sync, the Team and Enterprise feature that distributes a Claude Code plugin marketplace through claude.ai. It means claude.ai rejected one plugin because that plugin has a `bin/` directory at its top level. The rest of the marketplace still syncs. Move the executables to a different directory, such as `scripts/`, and point hooks or MCP server configs at them with this path:

```
${CLAUDE_PLUGIN_ROOT}/scripts/<name>
```